**Planning updates in the client-review agenda**

Planning updates is the fourth item on the meeting agenda generated by the `client-review` skill, in the meeting-prep-agent plugin of Anthropic's anthropics/financial-services repository. Allotted 5-10 minutes, it has four topics: life changes (job, health, family, home, education), whether income needs are changing, tax situation updates and estate planning updates.